One long-running query or transaction is enough to hold up an upgrade of self-hosted Claude Managed Agents. The new release starts your server only after it has migrated the database, and either kind of long-running activity can block that migration. So the first step in starting the new release on Kubernetes, ahead of any `helm upgrade` command, is to check that none shows up in your database's `pg_stat_activity`.